# Glossary: five terms for tuning Claude Fable 5.1

**False positive.** A harmless request that a safety classifier blocks by mistake. On Claude Fable 5.1 the blocked request returns `stop_reason: "refusal"`. These errors still happen on ordinary coding work, though less often than with Claude Fable 5's classifiers at launch. Hunting for vulnerabilities in source code is permitted.

**`low` effort.** At this setting Claude Fable 5.1 calls search and retrieval tools less readily than Claude Fable 5 and leans more on memory. Effort can be changed mid-conversation, so in some cases the easiest remedy is a higher level on just the affected turns, with the remaining turns left alone.

**`high` effort.** The recommended place to start with Claude Fable 5.1, and the simplest level for a long deliverable requested in one call. Step up to `xhigh` or `max` only where a measurement shows better quality. At those levels, `max` above all, the model can think longer before it writes, and it might draft much of the deliverable in its thinking and then repeat it in the reply. The price is a longer wait and more output tokens.

**`max_tokens`.** A single ceiling that covers both the reasoning done before the reply and the reply. A response that reaches it early arrives cut off. For a long deliverable at `xhigh` or `max`, choose a value large enough for both parts.

**Whole-file rewrite.** Producing an entire text file again to make a small change. Claude Fable 5.1 does this more than Claude Fable 5. The file usually ends up the same, but the rewrite uses more output tokens and time, except when the file is short or most of it changes. An instruction to minimize edit tokens and edit surgically, appended to the system prompt or first user message, restores Claude Fable 5's behavior on small and medium changes.